**The Console lists just two MCP tunnels for me. That leaves room for eight more under the cap, doesn't it?**

Not necessarily. MCP tunnels are created in a workspace, and the **MCP tunnels** list in the Claude Console shows only the tunnels in the current workspace. The MCP server picker for Claude Managed Agents filters the same way. The cap of 10 active tunnels, however, applies to the whole organization.

If other workspaces in your organization have seven active tunnels between them, your two bring the total to nine, leaving one. Check the list in each workspace to get the real count. The filtering also explains a tunnel that seems to be missing from the picker: it may belong to a different workspace.